A vice president reviewing a valuation slide wonders how small the text in a crowded comparables table can reasonably go, and how the source notes at the bottom should look.

For body content, the pitch-deck skill of the Pitch Agent plugin in Anthropic's financial-services GitHub repository lists typical sizes. Block content, meaning bullet points and body text, runs 11-14pt regular. Table headers, the column headings, are 10-12pt bold. Table body cells are 9-11pt regular. Footnotes holding sources and notes are 8-9pt italic.

For her table, that puts cell text at about 9pt at the low end, headers a little larger and bold, and the source line in 8-9pt italic. The skill treats all four as typical ranges and tells Claude to adjust them to what the template specifies.